A `PreToolUse` hook with the matcher `"Bash"` runs before every Bash tool call in Claude Code. In a team's `.claude/settings.json`, the hook can point to a script kept in the repository, here `.claude/hooks/block-rm.sh`, and that script is able to block the call.

```json
"hooks": {
  "PreToolUse": [
    {
      "matcher": "Bash",
      "hooks": [
        {
          "type": "command",
          "command": "\"${CLAUDE_PROJECT_DIR}\"/.claude/hooks/block-rm.sh"
        }
      ]
    }
  ]
}
```